**Can I stop the Managed Agents security check from poking through my project folder?**

Yes, ask it not to. By default, `/claude-api managed-agents-secure`, from the `claude-api` skill bundled with Claude Code, searches the files in the current folder for text that looks like a secret key. For matches it lists only the file names. Telling the skill to skip the search turns that part off. The rest of the check covers your Claude Managed Agents (beta) setup: it fetches the guide "Secure your Managed Agents deployment", then reads the agent, its recent sessions and scheduled deployments, and the environments and vaults that they use. All of this is reading only, and the skill changes nothing.